At the end of each month, the owner of a wedding-seating planner wants a count of every call the product made to the Claude API. She has been counting rows in her observability platform and suspects that some calls never appear there.

Those rows are OpenTelemetry spans, each a record of one step in a request, and they can't serve as a complete ledger. Span delivery is best effort. Also, any caller can turn off the sampled flag in a request's `traceparent` header, which leaves that request's spans out.

The Usage and Cost Analytics API fits her goal because it also counts requests that have no spans, typically within 4 hours. She takes the monthly total from that API and uses the spans to debug slow or failed requests.